Most of Daniel's day as a marketing analyst is spent in browser tabs, where he checks campaign dashboards and works in web apps. He would like to delegate some of that work to Claude, but the numbers he needs live on websites instead of in a folder on his computer.

Anthropic's on-demand webinar "Cowork Workshop: Foundations" addresses this case. Cowork is the mode of Claude that goes beyond chat to delegate real, multi-step work, and the webinar presents Claude in Chrome as the way to use it with web apps and dashboards. The topic falls under the heading "Use Cowork wherever your work lives." Daniel should look to that part of the one-hour session, which also covers Claude for M365 for in-document editing across Word, Excel, PowerPoint, and Outlook.